An affirmative defense can be charted element by element because it has elements of its own. The defendant must prove them, although for some defenses the plaintiff has to negate them once raised. Laches, waiver, release, estoppel, unclean hands, comparative fault, contributory negligence, assumption of risk, failure to mitigate, accord and satisfaction, and the statute of limitations are the examples given, without being exhaustive, by the `/claim-chart` skill in the litigation-legal plugin of Anthropic's claude-for-legal repository.